**Porting EFS cURL calls to an SDK: which headers can I delete?**

*My scripts set three headers by hand for customer-owned storage. After moving to the C# SDK, can all of that go?*

Most of it. The Anthropic C# SDK, like the other SDKs and the `ant` CLI, sends your credential and the `anthropic-version` header for you. On External Storage requests (an External Storage is Anthropic's record of your Amazon S3 bucket), it also adds `anthropic-beta: efs-2026-10-01`, the header for the Enterprise Frontier Safeguards (EFS) beta.

Keep one piece. Workspace requests that set `inference_data_privacy`, such as attach and detach, don't get the beta header automatically, so pass `efs-2026-10-01` to the SDK on those calls, or use `--beta` in the CLI.